**Running a daily summary and a Monday report at 9am**

A weekly report due at 9am on Mondays uses the cron expression `0 9 * * 1`, and a summary due at 9am every day uses `0 9 * * *`. In the email-agent demo of anthropics/claude-agent-sdk-demos, each expression is paired with the ID of a listener (an event-driven TypeScript script) and handed over along with the listeners manager:

```typescript
const scheduler = new CronScheduler();
await scheduler.initialize(listenersManager, [
  { listenerId: "weekly_report", cron: "0 9 * * 1" },
  { listenerId: "daily_summary", cron: "0 9 * * *" }
]);
```

That call to `initialize()` on a new `CronScheduler` is how the Claude Agent SDK demo starts scheduling.